**An unversioned claude.ai plugin passes a dependency range**

A claude.ai plugin with no stated `version` is accepted by Claude Code even when the plugin that depends on it asks for a range such as `~2.1.0`. When the claude.ai plugin does state a `version`, that value is tested against the range. A dependency installed from its marketplace is tested by the version of the installed copy instead. These checks cover dependency entries that name a marketplace, in a plugin that a user turned on for their claude.ai account and that Claude Code therefore loads as `<name>@synced`.